**Q: Retrieved a session in self-hosted Claude Managed Agents and the model ID isn't the one my agent is configured with. Bug?**

Most likely you're seeing model fallback. With the `anthropic` inference provider, another Claude model can answer a request that a safety classifier declines. When that fallback model wrote the latest reply, retrieving the session shows its ID in place of the agent's own model ID.

Searching your events for confirmation won't help, because no event reports a fallback. To check for one, retrieve the session and compare the model ID it shows with the model the agent names. Keep in mind that this tells you about the latest reply.